Planning a task, working across tools and checking its own output form the loop, or agentic engine, that Claude runs inside Claude Code when it works on a codebase. Anthropic uses that same engine for work whose material is a person's files and apps instead of source code. The product that applies the loop to files and apps is Claude Cowork.